**`command` sources for Claude Code plugin marketplaces**

A `command` source is a plugin marketplace source type that Claude Code 2.1.229 added on August 12, 2026. A local command, for example an IDE, prints the plugin directory. Claude Code re-resolves that directory each session and applies it without a restart. One option makes Claude Code use the directory in place:

```
mode: "link"
```